Self-hosted sandboxes relocate tool execution in Claude Managed Agents (beta) to your infrastructure, yet two things stay exactly as they are with a cloud environment: the compliance coverage of Managed Agents and the length of time it keeps conversation history. Under both options, the conversation history and tool results are sent to the Managed Agents service that Anthropic operates. The model gets the outcome of each tool call by that route.